Switching models partway through a conversation raises the question of whether the earlier reasoning survives. If the conversation began on Claude Fable 5.2, Claude Mythos 5.2, or Claude Sonnet 5.6, Claude Opus 5.5 is unable to read the thinking blocks that carry that reasoning. The model that reads them is Claude Opus 5.6, so moving there preserves the reasoning. It's likewise preserved in a move from Claude Opus 5.5 to Claude Opus 5.6.